When the goal is an AI response with little markdown formatting, one step is to cut back the markdown in the prompt itself. The reasoning, as Anthropic gave it on November 10, 2025, is that the way a prompt is formatted may carry over into how the AI styles its reply. Anthropic's article "Best practices for prompt engineering for 2026" lists this method of controlling output format under the heading "Match your prompt style to the desired output".